A CA (certificate authority) that an operator added to the image isn't trusted for `https://` routes by the Claude Enterprise MCP tunnel proxy under its default setting, and neither are public CAs. One switch in the `mcp-proxy` configuration covers both groups: changing `upstream.tls.include_system_cas` from `false` to `true`. The alternative is `upstream.tls.ca_file`, the path of a mounted CA bundle, and every `https://` route requires one of the two.